**Q: I'm back from a few days off and need to catch up on three Slack channels. With the Slack plugin for Claude Code, I assume I have to run the summarize command once for each channel?**

You don't have to. The Slack plugin in Anthropic's knowledge-work-plugins repository has a separate command for several channels at once. `/slack:summarize-channel` summarizes recent activity in a single Slack channel, while `/slack:channel-digest` gives a digest of recent activity across multiple channels, which you name in a comma-separated list:

```
/slack:summarize-channel <channel-name>
/slack:channel-digest <channel1, channel2, ...>
```

For three channels, run `/slack:channel-digest` once and list all three names with commas between them. The summarize command fits the case where only one channel matters.